**Exactly where is the `ant__` tool name check applied at session creation? And will it kill what's running?**

Claude Managed Agents (beta) refuses a new session with a 400 when a custom tool named `ant__...` is found in any of three places:

- the session's own agent, evaluated after any overrides;
- an agent in its roster, meaning the agents it delegates to as coordinator;
- an agent listed in `workflows.predefined_agents` for dynamic workflow runs.

A single match in any of them is enough, so a clean coordinator with one affected worker still fails. Sessions that already exist aren't stopped and go on working. To clear the error, update the affected agent with a `tools` list in which that tool is renamed or removed, which is the only kind of update such an agent accepts.